If two slow custom tool calls are in flight when you stop a session, a Python SDK worker for self-hosted Claude Managed Agents (beta) may give them a shared waiting period capped at 150 seconds, not 150 seconds apiece. Once that time is spent, the worker posts an error result for each call that hasn't completed and lets the tool keep running. This happens for tools the Python worker is unable to cancel, which are the synchronous custom tools defined with `@beta_tool`.